A mother whose son writes his maths by hand and dislikes typing wants to know whether a school assistant can cope with that, and whether she would see what he asked. RileyBot, a K-12 learning assistant that uses Claude, covers both, according to Anthropic's case study. Students can upload a photo of their work and get feedback on it, so a handwritten page can be submitted as a picture. They can also hold voice conversations, which the case study describes as a natural way to interact. On the oversight side, RileyBot flags inappropriate content for a teacher to review, and it gives parents visibility into their children's AI interactions, so she can look at what her son discussed with it.